# Worked Example: A Fourth Claude Account on One Phone Number

Priya is creating a new Claude account. At the phone verification step, where Claude sign-up texts a code to confirm access to a number, she enters her mobile number and gets an error saying that it was used too many times.

**Reading the error.** A single phone number can verify no more than three Claude accounts. The message tells Priya that three other accounts were already verified with hers.

**First option: an unused number.** She may verify with a different number that hasn't been used for verification yet. Priya tries a second phone, but the screen shows "Error sending code. Double check your phone number." That error means she needs to try a different number. The same would be true if she had reentered the number and still received no text.

**Second option: freeing her own number.** This route depends on knowing which email addresses belong to the accounts already verified with the number, and Priya does know them. She logs in to one of those accounts and contacts the Support team, asking for help unlinking her phone number from it. The unlinking is done by Support.

**Finishing.** Once the number has been unlinked, it can verify a different account. Priya enters it for her new account, and a six-digit code arrives by text message. She types the code on the verification screen, which confirms that she has access to that number.